**The three-line comment limit in the C# SDK**

Three lines is the most a comment may run on a non-public symbol in the Anthropic SDK for C# before a reviewer flags it as Important, the heading under which functional bugs are also reported. Separately from length, a comment that merely repeats what the code says is flagged in the same way. Both conditions share a single entry in `REVIEW.md`, the review instructions of anthropics/anthropic-sdk-csharp on GitHub.